A radio station's scheduling assistant needs the playlist tools from an MCP server, and the developer has sketched a `switch` statement mapping each tool's input definition and output format into something Claude accepts. Each new tool on the server would mean another case.

Skip the mapping. The Anthropic Go SDK turns MCP tools into tools for its beta tool runner, so schemas and results shouldn't be converted by hand. Given an open MCP `session`, range over its tools and wrap each one:

```go
var tools []anthropic.BetaTool
for mcpTool, err := range session.Tools(ctx, nil) {
    if err != nil { log.Fatal(err) }
    tool, err := mcp.NewBetaTool(mcpTool, session)
    if err != nil { log.Fatal(err) }
    tools = append(tools, tool)
}
```

`mcp.NewBetaTool`, from `github.com/anthropics/anthropic-sdk-go/v2/mcp`, takes one MCP tool plus the session and yields an `anthropic.BetaTool` along with an error. There are two errors per pass to check: one from the iteration and one from the conversion.